**Token endpoints in the Zoom Users API: what's there?**

Three are listed in the Zoom plugin's Users API reference in Anthropic's knowledge-work-plugins repository, shown here with their operation IDs:

```
GET     /users/me/zak            userZak
GET     /users/{userId}/token    userToken
DELETE  /users/{userId}/token    userSSOTokenDelete
```

The first gets the user's ZAK, which is the reference's term, and its path has the fixed segment `me` where other paths have `{userId}`. The second gets a user's token. The third shares its path with the second, but the DELETE method revokes a user's SSO token. So `/users/{userId}/token` carries two operations, and the ZAK has a path of its own.